Entry id, posting date, source system, batch id and preparer are the details needed about the journal entry or posting behind a general ledger (GL) line that is in break against a subledger. Claude is instructed to fetch them through the internal-gl MCP (Model Context Protocol) connector. The instruction is the "Pull the GL side" step that opens the trace path of break-trace, a skill in the GL Reconciler agent plugin from Anthropic's `anthropics/financial-services` repository.